**Q: I'm an associate at an early-stage fund, and the numbers we get from companies are patchy and never look alike. Does Anthropic have advice on where Claude fits for investors like us?**

It does, in the guide "The AI Investment Firm." For venture and growth investors, the distinctive process Anthropic names matches the problem you describe: "Turning sparse, messy company data into a comparable view." The guide recommends starting with Claude on sourcing, on founder and market diligence, and on portfolio KPI roll-ups, where KPI stands for key performance indicator. Anthropic's general reasoning is that a firm's starting point depends on where its people spend their hours.